**Q: I'm new here and have been running Research every time I need something small, like how to submit an expense report. It feels like overkill. Is there a quicker way in Claude?**

There is, if your organization is on a Team or Enterprise plan and has set up enterprise search. It appears in your sidebar as a project named "Ask" followed by the name your organization chose ("Ask Your Org"). Enterprise search is optimized for quick knowledge retrieval: it searches the internal sources you've connected, such as Slack or Google Drive, and responds faster than Research when you want a specific piece of information. That makes it the best choice for everyday knowledge access.

Research is designed for deep, multi-step work on complex projects, takes longer, and may use more messages.